**`BetaMessageAccumulator` and beta streaming**

The class `BetaMessageAccumulator` is the beta counterpart of `MessageAccumulator` in the Anthropic Java SDK. An accumulator builds the final Claude message, including content, tool calls, stop reason and usage, out of streaming events, so nobody has to join the deltas manually. The beta class applies when the stream comes from `client.beta().messages()`. A stream from the regular `client.messages()` path, such as one opened by `client.messages().createStreaming(params)`, is paired with `MessageAccumulator`.